**No science plugin at work: whom to ask**

Suppose a researcher signs in to Claude through an organization's Team or Enterprise plan and sees no sign of Claude Science. The person to contact is an Owner, and the question is whether the feature is on for the organization. Two conditions limit access. A paid Claude plan is needed, and because Claude Science is still a beta, it isn't available to every Team and Enterprise organization yet.